**A teammate at another org never saw this required health-information checkbox. Why do we?**

*It showed up again on our second EFS workspace.*

The checkbox depends on your organization's agreements with Anthropic. It appears when an organization that already has access to Enterprise Frontier Safeguards (EFS, in beta on Claude Platform) has both of these:

- a Legacy Zero Data Retention (ZDR) arrangement
- a Business Associate Agreement (BAA)

In that case the Claude Console shows a required checkbox about protected health information (PHI) each time you turn on EFS for a workspace, so seeing it repeatedly is expected. EFS isn't a HIPAA-eligible service and isn't covered under your BAA, so don't send PHI to a workspace that uses EFS.